**Q: Is there a workflow-specific beta header I have to stack on top of the Managed Agents one?**

There isn't. Dynamic workflows in Claude Managed Agents list exactly one required beta header:

```
managed-agents-2026-04-01
```

No second, workflow-named header appears among the requirements. A beta header gives you access to experimental features and new model capabilities ahead of the standard API, and dynamic workflows need one because they are in beta on every model. The feature itself lets an agent write a workflow, meaning a program that runs many agents and combines what they return. What is specific to workflows is an agent setting: you turn the feature on or off with `workflows` in the agent's `multiagent` block (`Workflows` and `Multiagent` in the C# and Go SDKs).